**Listing Bash patterns in `allowed-tools` for a Claude Code commit skill**

`allowed-tools` accepts Bash patterns separated by spaces. In the Claude Code skill below, it names three git patterns, so Claude can run matching `git add`, `git commit` and `git status` commands without per-use approval whenever you invoke the skill. The `disable-model-invocation: true` line keeps Claude from invoking the skill on its own.

```yaml
---
name: commit
description: Stage and commit the current changes
disable-model-invocation: true
allowed-tools: Bash(git add *) Bash(git commit *) Bash(git status *)
---
```

In auto mode, the classifier can still block a listed Bash command.